A consulting firm keeps three separate tenants in Lena's document-review product, and all three trust the same sign-in authority. Her draft code picks the first matching tenant when a token arrives. She is adding Enterprise Managed Auth, available on Claude Team and Enterprise plans, in which Claude gives her authorization server a signed identity assertion in place of an interactive OAuth consent.

Guessing the tenant isn't allowed. The assertion's `iss` names the issuer, and `aud_tenant` carries the tenant ID of a workspace, meaning a customer's tenant in her product. When several workspaces have registered the same `iss` and no `aud_tenant` picks one, the server must refuse the assertion. It must also refuse when `aud_tenant` names a workspace that hasn't registered that `iss`. Lena tests both refusals before launch.